True high availability at LaunchNotes was maintained through cross-region inference, and real-time updates scaled more efficiently thanks to deeper integrations with the company's database and search infrastructure, according to CEO Tyler Davis. He noted too that his teams had been building systems in Amazon Web Services (AWS) for years. Davis, speaking in Anthropic's LaunchNotes case study, credited these gains to Amazon Bedrock, through which the company uses Claude.